# Case study: three repositories, one skill

Priya maintains three projects that call the Claude API, and she works on all of them in Claude Code. Claude Code includes `claude-api`, an open-source Agent Skill that supplies Claude with reference material for the Messages API and for Claude Managed Agents (beta). She never installed it, because the skill ships with Claude Code.

**The Python service.** This repository already imports the `anthropic` SDK, and that import is enough to activate the skill automatically. The skill examines the project files, finds `requirements.txt`, and loads the Python documentation. Priya asks about the tool runner and gets help, since Python is one of seven languages with Messages API SDK, tool runner (beta) and Managed Agents (beta) coverage. The other six are TypeScript, C#, Go, Java, PHP and Ruby.

**The mixed repository.** Here a `tsconfig.json` sits beside a `go.mod`. Each file points to a different language, TypeScript and Go respectively, so when Priya asks for help building a Claude API feature, Claude asks her which language applies. Her request is what activated the skill: asking Claude to help build something with the Claude API is a trigger of its own.

**The Swift app.** Priya calls the skill by name:

```text
/claude-api
```

Swift is an unsupported language, as are Rust and C++. For these the skill provides cURL/raw HTTP examples. Its cURL coverage spans the Messages API and Managed Agents (beta), but there is no tool runner for cURL.